If a skill in your Claude Skills list carries a team indicator, an owner of your organization put it there for everyone. You can switch it on or off as you prefer. Owners on Team and Enterprise plans have this ability: they upload a skill, a package of specialized knowledge or workflow for Claude, and it appears for all users in the organization. Claude calls this provisioning skills organization-wide.